**Giving an agent a tool that you define**

When the built-in toolset doesn't include what an agent needs, say a search over your docs, you can declare the tool while creating the agent through the Claude API's `ant` CLI. State what it is called, what it does and what input it takes, in the `name`, `description` and `input_schema` keys, and mark it `type: custom`. The definition goes in its own `--tool` flag on the beta create command, where each `--tool` appends one element:

```sh
ant beta:agents create \
  --name "Research Agent" \
  --model '{id: claude-opus-5-6}' \
  --tool '{type: custom, name: search_docs, description: Search the docs, input_schema: {type: object, properties: {query: {type: string}}}}'
```